**Q: I'm about to install the Tavily plugin for Claude Code. Is there anything I need to set up besides the install itself?**

Two things are needed. First, the plugin requires a Tavily API key, which comes from tavily.com. Second, after installing the plugin you have to authenticate with the Tavily CLI to get started. The Tavily CLI is Tavily's command-line tool, and it powers the plugin's search, extraction, crawling and research skills in Claude Code. With the key in hand and authentication done, you can try a prompt such as "search for the latest developments in quantum computing" or run a skill such as `/tavily-search`.